**Our kill script runs from an on-call laptop. Does it need to be on the IP allowlist?**

We listed the app servers for Claude Managed Agents and figured that was enough.

**Answer:** It needs to be listed. When IP allowlisting (beta) omits the people and scripts that stop an agent, they cannot interrupt a session, and the session keeps running.

Two other groups belong on the list as well:

- **Servers that send tool results or approvals.** Without them, sessions waiting on those messages stay paused.
- **Self-hosted sandbox workers, plus the sandboxes they launch.** Without them, sessions can stay queued or stop making progress.

A laptop on a home or mobile network can change address without notice. For Managed Agents (beta), allowlisting works only on the first-party Claude API.